A vending-machine operator's platform team is writing a setup checklist for engineers who work in many languages. Each has the Anthropic SDK installed and wants to make tools from an internal Model Context Protocol (MCP) server runnable for Claude Managed Agents (beta).

The SDK's client-side MCP helpers do the conversion, and they need an MCP SDK installed alongside:

- TypeScript: `npm install @modelcontextprotocol/sdk`
- Go: `go get github.com/modelcontextprotocol/go-sdk`
- C#: `dotnet add package ModelContextProtocol`
- Java: `com.anthropic:anthropic-java-mcp`
- PHP: `composer require mcp/sdk`
- Ruby: `bundle add mcp faraday event_stream_parser`
- Rust: `cargo add rmcp --features client,transport-streamable-http-client-reqwest`
- Python: `pip install "anthropic[mcp]" "mcp>=1.24"`

One caveat belongs on the checklist: `EnvironmentWorker`, the prebuilt SDK worker that serves the tools from a self-hosted sandbox, exists only in the Python, TypeScript and Go SDKs.